A developer at a hotel chain has written a parser for log records about the sites that Claude may reach from Slack. Next come the records about where Claude's login for the booking system gets sent, and she has started a second parser.

The first one can be reused. In the Claude Tag Activity Feed, a "proxy rule" is either a domain entry or the hosts and paths that get a Bundle credential, and a Bundle is what event names call a proxy profile. A credential's rule events, `ccr_agent_proxy_rule_created` and `ccr_agent_proxy_rule_updated`, carry the same fields as a domain entry's rule events: `hosts`, `ports`, `methods`, `hosts_truncated`, `ports_truncated`, `path_pattern_count` and `action`. One parser that reads those fields handles both kinds. No rule event holds a secret. The Claude Tag API is in beta and is offered to Claude Enterprise organizations only.